# Worked example: examining one hour of a Managed Agents session

A developer wants to see what a Managed Agents session (beta, Claude API) did between 14:00 and 15:00 UTC, focusing on errors and status changes. The List Events endpoint can answer this with a time window and a type filter.

**The window.** Events at exactly 14:00 should count and events at exactly 15:00 should not. That calls for `created_at[gte]`, which is inclusive, and `created_at[lt]`, which is exclusive. The alternatives are `created_at[gt]` (exclusive lower bound) and `created_at[lte]` (inclusive upper bound). All four compare against `processed_at`, whatever their names suggest.

**Session types.** The candidates are `session.error`, `session.updated`, `session.usage`, the four status types (`session.status_running`, `session.status_idle`, `session.status_rescheduled`, `session.status_terminated`), `session.thread_created`, and the four thread status types (`session.thread_status_running`, `session.thread_status_idle`, `session.thread_status_rescheduled`, `session.thread_status_terminated`). The developer starts with three of them plus a workflow error type:

```
GET /v1/sessions/{session_id}/events?created_at[gte]=2026-01-15T14:00:00Z&created_at[lt]=2026-01-15T15:00:00Z&types[]=session.error&types[]=session.status_rescheduled&types[]=session.status_terminated&types[]=workflow_run.error&limit=1000
```

**Paging.** The `limit` of 1000 is the highest the endpoint allows. To continue past the first page, the developer repeats the request with `page` set to the opaque `next_page` cursor from the response.

**A closer look.** A second query over the same hour can swap in other families. The span types are `span.model_request_start` and `span.model_request_end` for model requests, along with `span.outcome_evaluation_start`, `span.outcome_evaluation_ongoing` and `span.outcome_evaluation_end`. Besides `workflow_run.error`, the workflow family has `workflow_run.created`, `workflow_run.status_running`, `workflow_run.status_idle`, `workflow_run.status_ended`, `workflow_run.phase_started` and `workflow_run.phase_ended`.